**What return types does the beta batches client use in Java?**

*I've switched my Claude Message Batches code to `client.beta().messages().batches()`. My variables are still typed `MessageBatch` and `MessageBatchIndividualResponse`. Do those carry over?*

They need renaming. On the beta batches path of the Claude Java SDK, used when a batch needs a beta feature, the result classes gain a `Beta` prefix:

- `MessageBatch`, the object describing the batch as a whole, becomes `BetaMessageBatch`.
- `MessageBatchIndividualResponse`, the result for a single request, becomes `BetaMessageBatchIndividualResponse`.

Don't extend the rename to the params classes. `BatchCreateParams` and `BatchResultsParams` keep their names on the beta path and are imported from `com.anthropic.models.beta.messages.batches`. So a migrated file typically mixes prefixed result types with unprefixed params types.